Before each match day, a fantasy football app compares ten players for a user's lineup. Claude requests a stat sheet for each player, reads all ten in full, and names two starters. The developer wants a ballpark figure for how much of that spend is avoidable.

The Claude API's programmatic tool calling lets Claude fetch the sheets from code in a code execution container (`code_execution_20260120` or later) and print a short comparison. As a rough illustration, making 10 tool calls directly uses about 10 times the tokens of making them programmatically and returning a summary. The gap exists because the individual sheets never enter Claude's context; only the code's final output does.

That multiple is an example and assumes that the script returns a summary. Actual savings vary with the shape of the workload.